Platform support for the Claude Messages API tool loop with thinking, the exchange in which a `thinking` block and tool call are returned to Claude with the tool's result, covers seven platforms, each with stable status:

- Claude API
- Claude Platform on AWS
- Amazon Bedrock
- Amazon Bedrock (bedrock-runtime)
- Microsoft Foundry
- Claude Models on Google Cloud (Anthropic managed)
- Claude Models on Google Cloud (Google managed)